**A request refused because the External Key did not pass validation**

When an External Key does not pass Anthropic's validation, the Claude API refuses the request with HTTP status 400. The place to look for an explanation is the error message, which states the reason whenever one exists. Among the error codes of the External Keys endpoints, this outcome is identified as `external_key_validation_failed`.